**Q: My manager asked me to "connect storage" for EFS, but I can't find that button. What am I missing?**

Connecting a bucket for Enterprise Frontier Safeguards (EFS, in beta) is done by an Organization Admin. In the Claude Console, that person opens the Data retention page at platform.claude.com/data-controls/retention, selects **Organization** at the top, and clicks **Connect storage**. They should first confirm that they are in the Anthropic organization whose workspaces will use the Google Cloud bucket.

If **Connect storage** is still missing or unavailable, contact your Anthropic account team. Do the same if the dialog opens but **Google Cloud Storage** is marked **Not available yet**.